A developer prototyping a recipe-tagging batch job is about to request her first Okta token for the Claude API. Her Python code sends a plain form post, where `build_signed_client_assertion()` is her own helper that signs a JWT with the Okta app's private key:

```python
import os
import httpx2

response = httpx2.post(
    f"{os.environ['OKTA_ISSUER']}/v1/token",
    data={
        "grant_type": "client_credentials",
        "scope": "anthropic.access",
        "client_assertion_type": "urn:ietf:params:oauth:client-assertion-type:jwt-bearer",
        "client_assertion": build_signed_client_assertion(),
    },
)
```

This request is the first step of Workload Identity Federation (WIF), which exchanges the Okta JWT for a short-lived Anthropic access token. One setting on the Okta service app deserves a check beforehand. For a request of this form to work, she might need to disable the Demonstrating Proof of Possession (DPoP) requirement on the application. Whatever she changes for the prototype, the production setup should still meet her organization's security requirements.